When a rebranding project wrapped up, its workspace Owner, Dana, tried to tidy up. She deleted the file of notes Claude had kept and flipped the project's Slack channel from public to private, assuming the two steps had cleared everything.

Neither step does quite that. In Claude Tag, which puts Claude in Slack channels for Team and Enterprise organizations, memory files (the notes it records as it works) and transcripts are separate records. Deleting a memory file leaves the transcripts in place. Switching a channel between public and private doesn't move what's already saved, so a note written to the shared workspace memory while the channel was public stays there after the switch.

If Dana wants Claude Tag's stored data deleted, that happens at the workspace or channel level.